**`multipart/form-data` forwarding to Zoom Scribe**

`multipart/form-data` is the format that a backend should use when it forwards browser-uploaded files to Zoom, according to the Scribe runbook in the partner-built Zoom plugin for Claude. The runbook rules out the alternative of wrapping the file in JSON as a `data:` URI. The rule appears among the runbook's quick probes for a Zoom Scribe transcription integration, the short tests it lists for use before deep debugging.